**Foundry is Foundry, right? I planned on Claude Opus 5.6 with compaction and preserved thinking on our Azure-hosted deployment.**

The two Microsoft Foundry offerings have separate lists, and Claude Opus 5.6 isn't on the Azure-hosted one. For this beta, which lets thinking stay valid in turns kept after an API-written summary, Microsoft Foundry (hosted on Azure) supports four models through the Messages API: Claude Opus 5.5, Claude Sonnet 5.6, Claude Sonnet 5.5 and Claude Haiku 5.5. No Claude Fable or Claude Mythos model appears there either.

To stay hosted on Azure with an Opus model, use Claude Opus 5.5. Microsoft Foundry (hosted on Anthropic) does list Claude Opus 5.6 for the feature.